**`org_limit` is null on one of my workspace limits. What does that mean?**

It means the organization has no limit configured for that limiter type. In the Claude API's List Workspace Rate Limits response, each item in an entry's `limits` array is a WorkspaceRateLimitValue, and its `org_limit` field reports the organization-level value for the same limiter type (such as `requests_per_minute`). The field is there for reference, so you can compare it with the workspace's own number, which is in `value`. Because `org_limit` is typed as a number or `null`, code that reads it should handle the `null` case before doing any comparison.